An in-house attorney at a mobile games studio is gathering documents to teach an AI tool how his team judges launches. He has a folder of product specs from the PMs and a folder of his own write-ups, and he wonders which matters.

For the product-legal plugin in Anthropic's anthropics/claude-for-legal repository, it is his write-ups. The plugin's cold-start-interview skill tells Claude to ask about the company, the review process and what the user has blocked before, and then to read ten of the user's past launch reviews. The wording is direct: "Not the PRDs — *your* reviews. That's where your calibration lives." PRDs are the product requirements documents; calibration means the company's sense of what blocks a launch and what ships. The reviews show where he blocked, where he waved a feature through and what he spent time on, so he should pull ten of them from the tracker or Drive.